**Q: Claude got the right answer in my eval but skipped a lookup step that my reference solution uses. Should that count as a fail?**

Not for the skipped step alone. Grade the outcome, not the path. A grader that requires an exact tool-call sequence, a specific phrasing or a particular intermediate step will fail a model that solved the task in a different valid way. What the grader should check is that the answer is correct and appropriately grounded. If the answer meets both conditions, it passes, whatever route produced it. If it is ungrounded, that is a legitimate reason to mark it down, and you can test for it without dictating the trajectory.